**I've built a small API and want AI agents to pay me each time they call it. Does the Circle Skills plugin have anything for the selling side?**

Yes, the relevant skill is accept-agent-payments. Its description in the Circle Skills plugin, listed in the Claude marketplace, says to use it when a developer wants to monetize an API, endpoint, service, model, dataset, tool or agent-facing resource. The payment approaches it names include Circle USDC pay-per-call payments, Gateway Nanopayments, x402 and HTTP 402. Your API fits the first category, and charging for each request matches the USDC pay-per-call option. A developer who wanted to charge for a dataset or a model would reach for the same accept-agent-payments skill.